**How do I fetch one RBAC Group's Claude Code managed settings?**

Call Get RBAC Group Claude Code Managed Settings, a beta organization endpoint of the Claude API, with the group's identifier in place of `{rbac_group_id}`:

```
GET /v1/organizations/claude_code/managed_settings/rbac_groups/{rbac_group_id}
```

The request retrieves the Claude Code managed settings of that one RBAC Group. If you first need to see which groups have managed settings, `GET /v1/organizations/claude_code/managed_settings/rbac_groups` lists them, highest precedence first. The default settings are retrieved from their own path, `GET /v1/organizations/claude_code/managed_settings/rbac_group_default`.